**The customer owns the bucket, yet the platform's ID goes in the policy**

An end customer creating its own S3 bucket and KMS key for Enterprise Frontier Safeguards (EFS) on Amazon Bedrock needs one number from the platform that serves it Claude: the platform's AWS account ID. Ownership of the storage doesn't change this, and a platform holding the bucket and key itself uses the same ID. The number is entered in two places, the bucket policy and the key policy, as the value of `aws:SourceAccount`.